`ant @completion` takes a shell name and generates a completion script for the `ant` CLI, the Claude API's command-line tool. Four shells are covered, under the names `bash`, `zsh`, `fish` and `pwsh`, the last standing for PowerShell. In fish, the script is generated and installed in one line:

```bash
ant @completion fish > ~/.config/fish/completions/ant.fish
```